**How is the Inspector V2 timeline laid out? I'm new to MCP and can't tell whether it's one release or several.**

It is a sequence of milestones. The Inspector V2 Working Group, a Working Group of the Model Context Protocol (MCP) community that is rebuilding the MCP Inspector, has a charter with seven success criteria grouped under three deadlines. Two criteria fall at the end of Q1: a complete Web UI and a finalized Inspector Core architecture. Four fall at the end of Q2: merging Core, merging the CLI and TUI Inspectors, deprecating the existing Inspector, and general availability of the new family. One falls at the end of Q3: Inspector Core running on MCP TypeScript SDK V2, which depends on the TypeScript SDK Working Group's delivery schedule.